**Q: Opus options on `bedrock-mantle`? IDs, and which ones are gated.**

Amazon Bedrock's `bedrock-mantle` endpoint, its Messages API endpoint for Claude, serves four Claude Opus models:

- Claude Opus 5.5: `anthropic.claude-opus-5-5`
- Claude Opus 5: `anthropic.claude-opus-5`
- Claude Opus 4.8: `anthropic.claude-opus-4-8`
- Claude Opus 4.7: `anthropic.claude-opus-4-7`

The last two, Opus 4.8 and Opus 4.7, have open access, meaning they are open to all Amazon Bedrock customers. The two newer ones are not listed as open. Amazon Bedrock sets access criteria separately for each model, so look up the criteria for Opus 5.5 and Opus 5 under Amazon Bedrock model access in the AWS console.